A developer building an internal dashboard needs to know the moment Zoom meetings begin, but his server cannot be reached from the internet. He would also like to transcribe an archive of older files.

The `build-zoom-rest-api-app` skill in the partner-built Zoom plugin (anthropics/knowledge-work-plugins) describes two ways of receiving events. Webhooks deliver real-time notifications for 100+ event types. WebSockets provide persistent event streaming without public endpoints, which fits a server that has no public address.

For the archive, the skill points to Zoom's AI Services / Scribe, which offers file and archive transcription via Build-platform JWT-authenticated endpoints.

If the dashboard later needs flexible queries, Zoom also has a GraphQL API that serves them from a single endpoint at `v3/graphql`. The skill marks GraphQL as beta.